Zoom RTMS video options, as listed by the Zoom plugin for Claude, cover codec, resolution, frame rate and data option. The codec is H.264 (7), JPG (5) or PNG (6). Resolution is SD (1), HD 720p (2), FHD 1080p (3) or QHD 2K (4). The frame rate runs 1-30 fps, typically 25. The data option is single active (3), speaker view (4), gallery view (5) or single individual stream. The plugin's example requests H.264 at 720p showing the single active speaker:

```javascript
const videoParams = {
  codec: 7,         // H.264
  resolution: 2,    // HD 720p
  fps: 25,
  data_opt: 3       // Single active speaker
};
```